An in-house regulatory counsel has just seen a revised policy approved. The shortfall it fixes still shows as open on her team's list, and she wants the record to say what was done and when.

In the regulatory-legal plugin of Anthropic's claude-for-legal repository, such shortfalls are called gaps, and each has an ID in the tracker. Mode 3 of the gap-surfacer skill closes one. She runs `/regulatory-legal:gaps --close` with the gap ID and adds a Resolution note:

```
/regulatory-legal:gaps --close GAP-001
Resolution: "Policy updated v2.3, approved [date]"
```

This updates the status to closed and records both the resolution and the close date. The note is required, because the skill does not close gaps on its own. Before closing, the skill has Claude check the user's Role. A user set as Non-lawyer is first asked about attorney review and must give an explicit yes.